`ANTHROPIC_BASE_URL`, `ANTHROPIC_API_KEY`, and `ANTHROPIC_AUTH_TOKEN` should be cleared from the terminal where you run Docker Compose commands for self-hosted Claude Managed Agents, such as during a rollback or when turning idle cleanup back on. If they are left set, Compose passes their values to your server, and the server uses them for model calls. One command removes all three:

```bash
unset ANTHROPIC_BASE_URL ANTHROPIC_API_KEY ANTHROPIC_AUTH_TOKEN
```